**Q: Why would a food bank be getting less donated food? I'd have guessed there's always leftover stock from grocery stores.**

Nick Davis, Chief Innovation Officer at Mid-Ohio Food Collective, explained it in Anthropic's case study: "As grocers get better at supply chain management and demand forecasting, some of the supply that used to end up at food banks is captured before it reaches us." For decades, food that grocers and manufacturers could not sell flowed to regional food banks, and that flow is shrinking. The timing was hard in the Food Collective's central and eastern Ohio service area. Changes to SNAP and disruptions to federal and state funding arrived while the number of people asking for help had nearly doubled compared to before the pandemic.